**Per-message effort and the models it needs**

Per-message effort changes how many tokens Claude spends on later turns of a conversation while keeping the prompt cache. The new level is delivered by a `system` message placed in the `messages` array of a Claude Messages API request. Only some models support it. Claude Sonnet 5.5 does on supported platforms, with one limit: under `thinking: {"type": "between_tools"}`, a per-message `output_config.effort` at a different level returns a 400 error, so adaptive thinking is required to vary effort by turn.